A quality technician at a wire harness shop learns that today's crimp failure resembles one reported last spring. He is about to note "seen before" and move on, but his manager would immediately ask what became of the fix made back then.

That question is the one the `ncr-writeup` skill in Anthropic's Claude for Manufacturing plugin puts first. When the recurrence search, which covers prior nonconformance reports and closed corrective actions (CAPAs), returns any match, the skill tells Claude to report whether the earlier corrective action held. The skill calls this "the highest-value line in the whole chain." A match alone leaves two possibilities open: the fix worked and today's problem is something new, recorded as `recurrence_prior_capa_held`, or the fix did not hold, recorded as `recurrence_prior_capa_failed`. The skill says these outcomes must not be collapsed.